A changed email address in an organization's identity provider (IdP) can cost a person their Claude access, because Claude accounts are tied to user emails. For related reasons, every Claude Enterprise user should appear in the IdP before the organization's Standard and Premium seats are migrated to usage-based seats. Both cautions apply where the IdP has become the source of truth for accounts, which happens once SCIM is enabled.